Pressing **Enter** at Claude Code's auto mode classifier charge notice ("We're changing auto mode to no longer charge for classifier requests in Claude Code. However, this session isn't eligible.") acknowledges it, and the notice isn't shown again during that session. There is a longer effect when the notice named a gateway: the acknowledgment also suppresses it on the same machine for 24 hours.